# Code review: an `env` block for Claude Code server-managed settings

An Owner of a Claude for Enterprise organization proposes this block for server-managed settings, the configuration that Claude Code fetches from Anthropic's servers. The review asks which entries trigger the security approval dialog in sessions that ask for approval, such as interactive sessions using an API key.

```json
{
  "env": {
    "DISABLE_AUTO_COMPACT": "1",
    "CLAUDE_CODE_DISABLE_1M_CONTEXT": "1",
    "ENABLE_BETA_TRACING_DETAILED": "0",
    "OTEL_LOG_RAW_API_BODIES": "1"
  }
}
```

**`DISABLE_AUTO_COMPACT`:** No prompt. Compaction and context window settings apply directly, as do model selection and behavior settings, feature and command toggles, terminal UI and accessibility options, and numeric limits, budgets and timeouts.

**`CLAUDE_CODE_DISABLE_1M_CONTEXT`:** Prompts. It is a context window setting, but it is excluded from the approval-free group.

**`ENABLE_BETA_TRACING_DETAILED`:** No prompt, since `0` is falsy and merely turns detailed tracing off.

**`OTEL_LOG_RAW_API_BODIES`:** Prompts as written. Only a falsy value such as `0` or `false`, which turns raw API body capture off, avoids approval.

The author also plans to add `ANTHROPIC_CUSTOM_HEADERS` with three headers:

- `Accept-Language` only tags requests and applies without the dialog.
- `anthropic-beta` changes API behavior and needs approval. The same holds for credentials, org or tenant selectors, and routing or host overrides; `Authorization`, `X-Api-Key`, `Host` and the `X-Amzn-Bedrock-*` headers all qualify.
- `X-Client-Version` looks like a label but needs approval, because the check matches words inside the name and finds `client` and `version`.

Check the syntax of each line as well. A name that is not a valid HTTP header token requires approval, and so does a value holding a character that HTTP headers can't carry. Clients older than v2.1.251 applied any `ANTHROPIC_CUSTOM_HEADERS` value without asking.